Numbered links reading 1, 2, 3 sit under the session table in a wedding-planning app's back office. The developer wired them to send the clicked number to Claude Managed Agents (beta) as `page=2` or `page=3`, the way the app's own database listing works.

Managed Agents reads that parameter differently. `page` is an opaque cursor, a token that the API issues and the client passes back unchanged. Its value is copied from the `next_page` or `prev_page` field of a previous response, and `prev_page` is currently returned only by `GET /v1/sessions`.

```
GET /v1/sessions?limit=25
GET /v1/sessions?limit=25&page=<next_page from the first response>
```

A Next button holding the latest `next_page` value replaces the numbered links. When a response has `next_page` equal to `null`, there are no more results and the button can be disabled.